To tell hand-made teams from synced ones, a solar installer's directory app checks whether the name ends in "-sync", and the guess is often wrong. Group records from Claude's Compliance API state this directly. List Compliance Groups (`GET /v1/compliance/groups`, scope `read:compliance_org_data`) returns Claude Enterprise groups, with fields including these:

```json
{
  "id": "rbac_group_01P9qRsTuVwXyZa2BcDeFgHjK",
  "name": "Engineering",
  "source_type": "scim",
  "roles": ["rbac_role_01N2pQrS8tUvWxYz5AbCdEfGh"]
}
```

`source_type` is `direct` for a group created manually through claude.ai and `scim` for one synced from an external identity provider through SCIM (System for Cross-domain Identity Management). The `roles` array lists the IDs of roles assigned to the group. Those IDs match the ones returned by List Compliance Roles, so the app can look up each role's name there.